# Troubleshooting: missing reasoning in logs from a Claude Sonnet 5.5 tool loop

**Symptom.** A Python application calls Claude Sonnet 5.5 with tools and adaptive thinking, and its logs show blank or absent reasoning.

**Check the `display` setting.** On this model `display` defaults to `"omitted"`, which returns thinking blocks with empty text. Passing `thinking={"type": "adaptive", "display": "summarized"}` puts a readable summary in `block.thinking`, and the block comes with a `signature`. In the Claude Cookbook's tool example, a signature was present on the thinking block ahead of the tool calls and on the one that followed the tool results.

**Check the follow-up request.** The call that returns tool results should carry the same settings as the opening call, plus the complete history:

```python
response = client.messages.create(
    model=MODEL_NAME,
    max_tokens=MAX_TOKENS,
    thinking={"type": "adaptive", "display": "summarized"},
    output_config={"effort": EFFORT},
    tools=tools,
    messages=full_conversation,
)
```

This matters for logging because Claude Sonnet 5.5 can think again once it has read tool output, a behavior called interleaved thinking. The Cookbook's follow-up response opened with a new `thinking` block and ended with a `text` block.

**Check which field the logger reads.** Branch on `block.type`, because each type stores its content in a different place:

```python
for block in response.content:
    if block.type == "thinking":
        print(block.thinking[:100])
    elif block.type == "text":
        print(block.text[:100])
    elif block.type == "tool_use":
        print(block.name, str(block.input)[:100])
```

A logger that handles only `text` blocks skips both the reasoning and the tool requests.

**Check the effort level.** Effort controls how hard the model thinks: `low`, `medium`, `high` (the default), `xhigh` or `max`. Adaptive thinking may skip thinking altogether on easy requests at lower effort. The Cookbook uses `"xhigh"` so that its small examples reliably produce thinking blocks.